**After creating a Managed Agents session in Go, how do I get its identifier and see what state it's in?**

Read them from the object that `client.Beta.Sessions.New` returns. In Anthropic's Go SDK that session object has an `ID` field and a `Status` field. Check the error first, then use the fields:

```go
session, err := client.Beta.Sessions.New(ctx, params)
if err != nil {
    panic(err)
}
fmt.Printf("Session ID: %s, status: %s\n", session.ID, session.Status)
```

Here `params` is an `anthropic.BetaSessionNewParams` value naming the agent and environment. Hold on to `session.ID`, because later Claude Managed Agents calls take it. For example, `client.Beta.Sessions.Events.Send` uses it to send a user message to the session.